# Pairing session: two engineers discuss sub-agents and the Claude API cache

**Noor:** Our orchestrator hands the conversation to a sub-agent through a second Claude API call, and that call never reads the prompt cache. I was about to add more `cache_control` breakpoints.

**Tomas:** Hold off on markers. Three design choices influence caching more than marker placement: a frozen system prompt, tools and model that stay the same through the conversation, and forks that reuse the parent's exact prefix. Those get fixed first. How does the sub-agent build its request?

**Noor:** It regenerates `system` from a template and passes a shorter tool list.

**Tomas:** That explains the misses. The cache matches the prompt byte for byte from the start, and a fork whose `system`, `tools` or `model` differs in any way misses the parent's cache entirely. Copy all three verbatim and add the sub-agent's instructions at the end. The same applies to summarization and compaction calls.

**Noor:** Could the fork at least run on a different model?

**Tomas:** It can't read the parent's entries if it does. Caches are model-scoped, which is also why switching models midway through the main conversation invalidates the whole cache.

**Noor:** We have one more helper that classifies uploaded files. Each prompt begins with that file's text and shares nothing with the others.

**Tomas:** Send those without `cache_control`. When roughly the first 1K tokens differ on every request, there is no reusable prefix. A marker would make each call pay the cache-write premium, and the number of reads would be zero.